**How to run a demand-letter intake with the litigation-legal plugin**

This procedure uses the demand-intake skill from the litigation-legal plugin in Anthropic's claude-for-legal repository. Use it to prep a demand letter or to capture context before drafting a payment demand, breach/cure notice, cease-and-desist, employment separation or preservation demand.

1. **Start the skill.** The command is `/demand-intake`, and it accepts `[title] [--full]`. Add `--full` when you want the complete intake whatever the materiality heuristics say.

2. **Let the practice profile load.** The skill begins by having Claude read this file for your demand-letter practice, landscape, risk calibration and house style:

```
~/.claude/plugins/config/claude-for-legal/litigation-legal/CLAUDE.md
```

3. **Answer the posture questions.** A step called "Posture for this matter" comes first, ahead of the core questions, and covers tone, response window, marking and signer. Leave none blank, because the skill directs Claude to ask again instead of using a practice-level default.

4. **Work through the questions.** Eight core questions are always asked. A strategic block follows if the demand is material or you passed `--full`.

5. **Find the saved file.** The skill builds a slug, the name of the demand's folder, from the title, the counterparty and the year-month, then writes:

```
~/.claude/plugins/config/claude-for-legal/litigation-legal/demand-letters/[slug]/intake.md
```

6. **Move to drafting when you choose.** The closing confirmation is "Intake saved. Run `/litigation-legal:demand-draft [slug]` when ready."